**Q: I'm writing a Claude Code mod and assumed any mod can call `$.prompt.media` and `$.session.identity()`. Is that correct?**

That's not correct. Claude Code 2.1.299 added both APIs for mods installed by managed settings, so how the mod was installed matters.

`$.prompt.media` is meant for a `prompt.submit` hook. It lets that hook read the bytes of an image or document attached to the prompt.

`$.session.identity()` reports how the session is signed in. It also gives the session's organization and email, with one more condition: the managed `forceLoginOrgUUID` setting has to list that organization.